**Bracket notation for list parameters**

Bracket notation is how the Claude Enterprise Admin API accepts list parameters in a query string. The parameter name is followed by `[]` and repeated once for each value. Two user IDs, for instance, are sent like this:

```
user_ids[]=user_01AbCdEfGh&user_ids[]=user_01JkLmNoPq
```

The Claude Enterprise Admin API is in public beta and is available to organizations on Enterprise plans with usage credits enabled.